Language tutor turned app builder Elif wants students to record a short spoken answer, upload it, and see the text appear right away. She is unsure which way of calling the transcription service suits that.

The Scribe skill in the partner-built Zoom plugin points to Zoom Scribe's fast mode, which uses `POST /transcribe` and returns immediate synchronous JSON. The skill recommends fast mode when a user uploads one file, when latency matters more than throughput, and when file size and duration are manageable. Elif's case matches all three, since each student sends one brief clip and is waiting for the result.

The skill names one more case for fast mode: building pseudo-streaming over short microphone chunks from a browser UI, meaning repeated short uploads that approximate a live feed.